To tell whether an MCP tunnel install in Claude Enterprise holds the wrong tunnel domain or ID, put the tunnel's page in claude.ai next to the proxy's log. When the domain logged by the proxy isn't the one that the page shows, the wrong domain or ID needs correcting. The value to compare is `tunnel_domain`, found in the line that says `refused inner TLS handshake`.